# Timeline of a Custom UI meeting on Windows

This timeline traces the Custom UI video rendering example for the Zoom Meeting SDK on Windows, found in the partner-built Zoom plugin of anthropics/knowledge-work-plugins. Custom UI means that the app supplies its own window, and the SDK renders video into a container placed inside it.

**While connecting (`MEETING_STATUS_CONNECTING`).** The app creates its window, the Custom UI manager and the video container. The example warns against waiting for IN_MEETING to do this, since the container has to be ready before the SDK begins rendering.

**Once in the meeting (`MEETING_STATUS_INMEETING`).** Video elements are created in the container. One is the active speaker element, which follows whoever is talking. The example notes that `Show()` by itself is insufficient for this element, because tracking begins only with `Start()`.

**At meeting end.** Teardown runs as follows:

```cpp
void Cleanup() {
    if (pVideoContainer) {
        pVideoContainer->DestroyAllVideoElement();
        pCustomUIMgr->DestroyVideoContainer(pVideoContainer);
        pVideoContainer = nullptr;
    }
    if (pShareRender) {
        pCustomUIMgr->DestroyShareRender(pShareRender);
        pShareRender = nullptr;
    }
    if (pCustomUIMgr) {
        DestroyCustomizedUIMgr(pCustomUIMgr);
        pCustomUIMgr = nullptr;
    }
    if (hMyWindow) {
        DestroyWindow(hMyWindow);
        hMyWindow = nullptr;
    }
}
```

Four objects are released: the video container, the share render that displays shared screens, the manager and the window. A null check guards every block, and every pointer ends as `nullptr`. The example states its ordering rule as "elements first, then container, then manager". In the code, the share render goes between the container and the manager, and the Win32 window is the last thing destroyed.